# Specification: an `ask()` helper for self-hosted Claude Managed Agents sessions

**Purpose.** A Python SDK function that sends one message to an idle, existing session on a self-hosted Claude Managed Agents server and returns the reply text.

```python
def ask(client, session_id, text):
    parts = []
    with client.beta.sessions.events.stream(session_id) as stream:
        client.beta.sessions.events.send(
            session_id,
            events=[{"type": "user.message",
                     "content": [{"type": "text", "text": text}]}],
        )
        for event in stream:
            if event.type == "agent.message":
                parts += [b.text for b in event.content if b.type == "text"]
            elif event.type == "session.status_terminated":
                return "".join(parts)
            elif (event.type == "session.status_idle"
                  and event.stop_reason.type != "requires_action"):
                return "".join(parts)
    raise RuntimeError("stream ended before the turn did")
```

**Requirement 1: listen, then speak.** The send happens within the open stream, because events that occur before a stream opens are not delivered on it.

**Requirement 2: collect text only.** The agent replies through `agent.message` events, and the helper keeps `text` from blocks whose type is `"text"`.

**Requirement 3: tolerate worker delays.** A tool call that a worker runs, such as `bash`, pauses the session with `requires_action` only if no worker picks it up for about 3 minutes. The helper keeps reading, and the turn resumes when a worker runs the call.

**Limit 1: tool answers.** `requires_action` also covers custom tool calls and tool confirmation requests, which your code alone can answer. The helper sends no such answers, so it is unsuitable for agents that use either.

**Limit 2: reconnection.** The server can close a stream that has had no events for 10 minutes, although the agent may still be working. The loop doesn't reconnect. The final line raises an error if the loop runs out, so that partial text isn't returned as a complete reply.